**Q: I was told the TypeScript Vertex SDK for Claude can only use whatever Google credentials it picks up by default. Am I really stuck with that?**

You have more choices than that. `@anthropic-ai/vertex-sdk`, Anthropic's TypeScript/JavaScript library for Claude on Google Vertex AI, supports three authentication methods on its `AnthropicVertex` client:

1. The default Google Cloud authentication flow, which the client uses automatically.
2. A custom `GoogleAuth` configuration, passed through the `googleAuth` option. `GoogleAuth` comes from `google-auth-library` and can, for example, point at a service account key file.
3. A pre-configured `AuthClient`, passed through the `authClient` option, meant for advanced cases such as service account impersonation.

The default flow needs no authentication option at all. The other two are set in the `AnthropicVertex` constructor.